**Q: Okay, I've gone through the query, project and block tools for the DrugBank plugin in Claude. Is there anything else in its tool list, maybe something with "monitor" in the name?**

There are five more. Besides the read-only query tools and the tools for projects and blocks, the DrugBank plugin for Claude lists `create_monitor`, `monitor_block`, `list_monitors`, `pending_changes` and `adopt_fetch`. Three of them carry "monitor" in their names. The Claude marketplace listing gives these five by name only. As with the rest of the plugin, an active Biopharma OS account is required, and your organization's administrators can limit which actions are allowed.